**Simple compaction includes last-N summaries**

Simple compaction, the recommended client-side way to shorten Claude API conversations under preserved thinking, does not require the summary to cover the entire history. Summarizing the last N turns and dropping the rest qualifies as well. One condition decides it: nothing older than the summary may be replayed verbatim. When that holds on a model like Claude Mythos 5.2 or Opus 5.5, the request carries only the summary, a plain user message, and the new turn.